Shorter replies or a different tone from Claude Fable 5.2 or Claude Mythos 5.2 come from prompt wording, since the effort parameter barely affects how long the replies are. Choosing the effort level itself takes a sweep across your own evals; values carried over from Claude Fable 5.1 are not a substitute. Total output, thinking plus response text, cannot exceed `max_tokens`, which should be large whenever effort is `high` or greater.